**Q: File uploads through Claude's Files API work in my coworker's Foundry project and fail with 400 in mine. Same code. What should we compare?**

Compare the hosting option of the two deployments. Claude on Microsoft Foundry comes as either Hosted on Anthropic or Hosted on Azure, and the Files API works only on the first. If yours is Hosted on Azure, the 400 is expected behavior.

Three other features share that rule: code execution, Agent Skills in the Messages API, and programmatic tool calling all return a 400 on Hosted on Azure. The web tools do run there, but only in their basic versions, `web_search_20250305` and `web_fetch_20250910`. Moving to a Hosted on Anthropic deployment gives you the Files API along with the other three features.